With 30 days or fewer left on its server certificate, a Claude Enterprise MCP tunnel install on the setup token or **Your own CA** option should receive a new one, signed by its own certificate authority (CA). You supply no token, make no API call, and leave that install's proxy running. The daily renewal does this work. One thing stays with you: reading the CA's expiry date on the tunnel's page, which renewal doesn't check.